Whenever an entry looks missing, an engineer at a wedding-planning platform rewinds the log collector's bookmark by hand and lets it replay. The collector ingests the whole Compliance API Activity Feed for the company's Claude organization, and the missing entries are Security posture activities that became queryable late, with a `created_at` already in the past.

Two scheduled re-reads of `GET /v1/compliance/activities` replace the manual rewind:

- **On every run:** set `created_at.gte` to 4 hours before now, computed once at the start of the run, in UTC and URL-encoded.
- **Once a day:** run the same loop with a 15-day window, which also reads an activity that becomes queryable up to 14 days after its `created_at`.

The existing integration needs both. The daily pass also picks up what was missed when runs fail or stop for longer than 4 hours. Because the windows overlap, the collector must deduplicate on `id`.